**Three resorts, one login service, one route to the model**

A ski-resort operator gives each of its three mountains a separate deployment of self-hosted Claude Managed Agents for lift-maintenance planning. All three use the same identity provider for single sign-on and send model calls through the same model gateway, which forwards them to a provider. The developer copied one configuration three times and now wonders which values must differ.

Two of them concern these shared services:

- **`audiences`:** Give each deployment entries that no other deployment lists. A deployment then refuses single sign-on tokens meant for the other mountains.
- **`inference.headers`:** Give each deployment its own value for a header such as `x-tenant-id`. The model gateway can then tell the deployments apart.

These settings come on top of the basic separation, in which every deployment has its own database, server API key, and workers.